Developers on API accounts who were building with Claude Sonnet 5 faced no price change when its introductory rates became its standard rates. They could continue at the price they already had, which was $2 per million input tokens and $10 per million output tokens. Anthropic said so on August 10, 2026, in the Claude changelog entry "Claude Sonnet 5 introductory pricing is now the standard price," whose account type is listed as API.